Hundreds of research projects, spread across institutions and scientific domains, have so far received backing from one grant program, according to Anthropic, which runs it. The program is meant for ambitious research, and it pays for months of sustained work by granting extra usage credits. Anthropic calls this grant program AI for Science and presents it alongside the Claude Team plan for scientists.